The CTO of a mapping company wants automated pull request review on eighty repositories and needs a cost forecast first. Guessing from someone else's numbers won't reflect her codebase.

A small pilot of Claude Code Review produces an estimate from her own pull requests:

1. Set a monthly spend limit for the pilot.
2. Turn on Code Review for a few representative repositories, with **Review runs** set to **Once after PR creation** or **Manual (@claude review)**.
3. After several reviews have run, open claude.ai/analytics/code-review and select the week or month when most of the pilot's reviews ran.
4. In the **Repository breakdown** table, read each repository's **Avg $/run**, the estimated average cost, before credits, of the reviews Claude posted.

Multiplying that average by the repository's monthly pull request count gives the estimate. For **After every push**, she multiplies again by typical pushes per pull request.